**Handling Dropbox shared links and file requests through Claude**

For Dropbox shared links, Claude has three tools to work with: `create_shared_link`, `get_shared_link_metadata` and `list_shared_links`. File requests are covered by a separate trio, made up of `create_file_request`, `get_file_request` and `list_file_requests`. All six appear in the tool list of the Dropbox connector for Claude in the Claude marketplace, whose description names creating sharing links as one of the things a user can do without switching tools.